**`repeat`, `text` and `coordinate` on key and click inputs**

`repeat` is an optional field of `BetaComputerKeyInput`, which the `key` method of a beta computer toolset driver receives along with `text`. A TypeScript driver can default it with `input.repeat ?? 1`. On `BetaComputerLeftClickInput`, passed to `left_click`, `text` is a modifier to hold, such as `"shift"`, and `coordinate` is `[x, y]`, or null or undefined for a click at the cursor. When `left_click` returns nothing, the result Claude reads is "Clicked." `this.display` is your desktop wrapper.

```typescript
await this.display.press(input.text, input.repeat ?? 1); // in key
await this.display.click(input.coordinate, input.text); // in left_click
```